Mythos is Anthropic's most capable model class, according to the company's July 24, 2026 article on choosing a Claude model, which credits it with frontier capabilities across domains. Anthropic singles out three areas where the Mythos class is especially capable: coding, long-running agent tasks, and solving problems that AI has not reliably handled before.